A trainer preparing a course on security automation wants complete samples for her students to study. A blank page teaches them little, and she would rather not write every sample herself.

The CrowdStrike Falcon Fusion plugin, listed in the Claude marketplace, includes 25 example workflows from CrowdStrike's Content Library. Its listing describes them as production-grade and says they are included as reference implementations, meaning finished Falcon Fusion workflows that can be consulted as models. They come with a plugin whose main job is building new workflows from a natural language prompt, where Claude finds the actions, authors and validates the YAML, imports the workflow and releases it. Her students can read the 25 examples and then describe a workflow of their own.